When a recurring agent job is finished for good, Claude Managed Agents (beta) offers a way to end its scheduled deployment permanently. The cron schedule terminates, and no further modification of the deployment is possible afterward. A team that might want the schedule back should pause instead, as pausing is not terminal. The permanent option is archiving, which the Python SDK performs like this:

```python
client.beta.deployments.archive(deployment.id)
```